**Q: Claude Code rejected the path from my WorktreeCreate hook even though the directory exists. The repo has a `worktrees` symlink that I go through. Is that the problem?**

Most likely. Claude Code refuses any path returned by a WorktreeCreate hook that passes through a symlink below the repository root, because a symlink committed to the repository could redirect the worktree outside it. It also refuses an absolute path containing `.` or `..` segments. The error names the rejected component, so it will tell you whether the symlink or a dot segment triggered the refusal. Change the hook to return a normalized path that doesn't pass through a symlink inside the repository.